**What breaks when moving from Sonnet 5 to Sonnet 5.5?**

*We run `claude-sonnet-5` with an Opus 4.8 advisor. I figured 5.5 is a drop-in swap.*

It isn't for the Claude API advisor tool (beta). Three things need attention when the executor (the request's `model`) becomes `claude-sonnet-5-5`:

1. Claude Opus 4.8, Opus 4.7, Opus 4.6, Sonnet 5 and Sonnet 4.6 advisors return a 400. Set the tool's `model` to `claude-mythos-5-2`, `claude-fable-5-2`, `claude-mythos-5-1`, `claude-fable-5-1`, `claude-mythos-5`, `claude-fable-5`, `claude-opus-5-6`, `claude-sonnet-5-6`, `claude-opus-5-5`, `claude-opus-5` or `claude-sonnet-5-5`. Without meeting Opus 5.6's data retention requirement, use `claude-opus-5-5`.
2. Every accepted advisor returns `advisor_redacted_result`, whose `encrypted_content` you can replay but not read. The plaintext that Opus 4.8 returned is gone.
3. Claude Sonnet 5.5 rejects forced `tool_choice`, so nudge the advisor call from the prompt.